Lusha is a plugin listed in the Claude marketplace for finding and enriching business-to-business (B2B) contacts and companies. According to Lusha's listing, a user asks Claude for a contact, and Lusha returns that person's verified business email, direct dial and company details, together with dated buying signals. The listing suggests this sample request: "Find 20 VP of Engineering contacts at Series B companies in New York, and tell me who raised funding this quarter."